**Q: We run a coordinator that delegates to three subagents. If I pause just one subagent on our self-hosted Claude Managed Agents server, does the coordinator carry on untouched?**

Expect two effects on the coordinator, even though you never paused it.

First, any coordinator session in which the paused agent is running a command loses its sandbox. Unpausing the subagent later won't recover that sandbox's processes, logs, or files outside a `/workspace` volume.

Second, as long as the pause lasts, a coordinator that lists the paused agent as a subagent can't start new sessions. Those requests fail with HTTP `400`, and `error.details.error_code` is `agent_paused`, the same code that a new session on the paused agent itself receives.

Check which coordinators list the agent so that their owners aren't surprised by the errors.